Before connecting a set of plugins, a publisher of travel guides checks the content through a shared HTTP wrapper. The wrapper tags outgoing requests with a regional text encoding, and the check is rejected with `400`.

If `error.details.error_code` is `unsupported_charset`, the problem is the `Content-Type` header. The Plugins API, available to Claude Enterprise organizations, returns this code on an upload or on `validate_archive` when that header names a character set outside three accepted ones:

- UTF-8
- ISO-8859-1
- US-ASCII

The developer can fix the wrapper in either of two ways: leave the charset out of `Content-Type` altogether, or declare one of the three. Because uploads are subject to the same check, the change should cover the calls that create plugins and versions as well as the validation call.